**Does `Shift+Enter` give me a newline in Claude Code everywhere? I assumed it did, but a teammate on Windows says it depends.**

Your teammate is right: it depends on the terminal. `Shift+Enter` works natively for multiline input in Claude Code in these terminals:

- iTerm2
- WezTerm
- Ghostty
- Kitty
- Warp
- Windows Terminal 1.25 or later

For Windows Terminal, the version is the thing to check, since native support starts at 1.25. Anyone whose terminal isn't on this list can use `Ctrl+J`, which works in any terminal without configuration, or `\` followed by `Enter`, which works in all terminals.